The night before losing access to his desktop research app, a computational physicist had it submit a long simulation to the university cluster. He now wonders whether the run was killed and whether the output will appear in his account by itself.

Access to the standalone Claude Science app ended on December 16, 2026 (January 8, 2027 for Enterprise), but that didn't stop remote work. Jobs that Claude sent to a cluster or server over SSH keep running until they finish or reach their time limit.

Their results, however, don't move to Claude automatically, so he has to collect them himself. Once the job finishes, he logs in to the cluster, finds the scratch directory that the standalone app used, opens the job's folder under `.claude-science/jobs/` inside it, and copies the files he needs.